**The workspace condition for an Anthropic CMEK key on AWS**

The workspace condition is an optional addition to the key policy of an AWS KMS key used as a customer-managed encryption key (CMEK) with Claude Platform. It names the workspaces that are allowed to use the key, and a workspace left off the list can't use it. An organization that skips this step keeps the key policy from CMEK setup, which lets every one of its workspaces use the key.